**Refused-scheme and disabled-member errors (browser use tool)**

These two errors come from your executor, the application code that runs calls for the Claude API's browser use tool. A refused-scheme error answers a navigation that the executor declines because of the URL's scheme, with text like `Error: Navigation refused. Only http and https URLs are allowed.` A disabled-member error answers a call to a member tool that is disabled or unimplemented. Each is an `is_error: true` result, as in this example of the second kind:

```json
{
  "type": "tool_result",
  "tool_use_id": "toolu_013h2Q55HcNwVyapSpy2s5ZG",
  "toolset_name": "browser",
  "is_error": true,
  "content": "Error: javascript_exec is not enabled in this environment."
}
```